**EFS eligible and Encryption keys: what each control requires**

**EFS eligible** and **Encryption keys** are Claude Console controls used by platforms offering Enterprise Frontier Safeguards (EFS). Both require the Organization Admin role. **EFS eligible** additionally needs the organization to have accepted the EFS terms. If both conditions hold and it is still missing, ask the Anthropic account team. **Encryption keys** additionally needs **Organization** selected on the **Data retention** page. If it is still missing a day after you got access to EFS, ask the account team or contact support.